Halfway through his morning, a procurement specialist named Andre tried to copy his chats and projects from Claude for Government Web into Claude Desktop, and the import failed. He wondered whether to open a ticket straight away or start rebuilding his projects manually.

The first response to a failed import is simply to try it again, starting from Settings, then Import and export, then Import. If the import keeps failing, or if it finishes and something is missing, Andre should ask his administrator. One absence is normal: projects that other people shared with him do not come over. The import also requires an up-to-date Claude Desktop and the same work email he used on the web app.